**Worked example: before and after a client call with Meeting Memory by Grain**

This hypothetical example follows an account manager whose past meetings are recorded in Grain. She uses Meeting Memory by Grain, a plugin in the Claude marketplace whose listing says it converts Grain meeting recordings into answers, follow-ups, prep, patterns and shareable work product. Each step pairs her request with the component that the listing describes for it.

**The day before the call.** She asks for a briefing on the client account. A request for prep or a briefing on a meeting, person or account is the case that prep-me is meant for, and that component readies her for the upcoming conversation from her Grain meeting history.

**The morning of the call.** She wants to know whether she has promised the client anything that is still open. Questions about action items and promises fit what-do-i-owe, which recovers open commitments from Grain meetings. The result described in the listing is a ledger with three parts: what she owes, what other people owe her, and unowned loose ends.

**After the call.** She needs a recap for the client and an update for her own team. The follow-up component drafts sendable work product from Grain meetings, and both a client recap and an internal update are among the forms its description names. The same component can also draft a follow-up email, a brief, a decision log, an evidence pack or a ticket.